# Worked example: registering a bucket and reading a failed check

An administrator wants to register a bucket from the organization's AWS account as External Storage, using the Claude API's beta organization endpoints.

The first call is Create External Storage:

```
POST /v1/organizations/external_storage
```

The bucket is saved as `pending_configuration`. It has not been verified yet, because verification takes place when the storage is activated. The administrator therefore calls Activate External Storage, which verifies pending storage and makes it available:

```
POST /v1/organizations/external_storage/{external_storage_id}/activate
```

Suppose verification fails two checks. The beta describes each failed check with its own `BetaExternalStorageFailedCheck` object, which holds `check` (the name of the failed check), `message` (a plain-words account of what failed and how to fix it) and `role` (the part of the access grant involved).

In this example, one object has `role` set to `ingest`. Since the bucket is on AWS, that value refers to one of the IAM roles that the administrator's setup created. Had the bucket been on Google Cloud, it would refer to the grant to one of Anthropic's service accounts. The other object has `role` set to `null`, which means that its check is not about a part of the grant. For both, `message` supplies the fix.

After making the fixes, the administrator activates the pending storage, and this time it becomes available. A later activate call cannot serve as a re-check: storage that is already available, active or draining is returned unchanged, and no check runs.